**What an output style is in Claude Code**

An output style is a set of instructions that fixes three things for every response in a Claude Code session: the role Claude takes, its tone, and the format of what it writes. Because the instructions last for the whole session, a preference such as "keep it short" or "explain each change" doesn't have to be typed into every prompt. Built-in styles can shorten responses, attach an explanation to each change, or get Claude working without routine questions.

Claude Code begins in the Default style. Default is the state in which no output style has been selected. Claude Code adds no style instructions, and Claude works from the standard system prompt, which is written for software engineering tasks. Even so, `default` is listed by the `/output-style` command next to the other styles and is selected the same way they are.

Four more styles ship with Claude Code: Proactive, Concise, Explanatory and Learning. All four are additions to the default. Each retains the standard software engineering instructions and layers its own instructions over them, so a session in any built-in style is still a software engineering session that differs in how Claude works with you and reports back.

Users can also write a custom output style with their own instructions. A custom style can go further than the built-in ones and change Claude's role entirely, for example to a writing assistant or a data analyst rather than a software engineer.